A DevOps contractor's script prints "something changed" whenever Claude Code's configuration is edited mid-session. To find out what, it compares timestamps on several files, which he finds clumsy.

The script is a `ConfigChange` hook, and Claude Code already tells it what happened. Besides the common input fields such as `session_id` and `cwd`, the event carries `source`, the type of configuration that changed, and optionally `file_path`, the path to the modified file. A command hook reads this JSON on stdin:

```json
{
  "session_id": "abc123",
  "transcript_path": "/Users/.../.claude/projects/.../00893aaf-19fa-41d2-8238-13269b9b3ca0.jsonl",
  "cwd": "/Users/...",
  "hook_event_name": "ConfigChange",
  "source": "project_settings",
  "file_path": "/Users/.../my-project/.claude/settings.json"
}
```

He can drop the timestamp comparison and branch on `source`. Because `file_path` is optional, the script should also handle input in which it is missing.